Suppose new Claude Platform workspaces should all use one particular bucket, or encrypt data with a key that you manage. An organization can demand customer-owned storage or a customer-managed key in general, or point to the exact bucket or key. It can likewise fix Anthropic Human Review as on or off, a choice labeled **Who reviews flagged cases?** in the Claude Console. These choices belong to the **Policy for new workspaces** in Enterprise Frontier Safeguards, a beta feature.